The Routing Implementation reference belongs to the `zoom-general` skill of the partner-built Zoom plugin, which lives in Anthropic's knowledge-work-plugins repository on GitHub. It gives a concrete TypeScript model for routing a complex developer query from `zoom-general` to specialized Zoom skills. The model assumes Node.js 18+ as the runtime and TypeScript 5+ as the language. Its input is a free-form developer prompt, and its output is a deterministic handoff contract that holds a primary skill, chained skills, a rationale and, if required, follow-up questions.